**Troubleshooting: the Ruby tool runner never hands me the tool results**

*Symptom.* An application uses the beta tool runner in Anthropic's Ruby SDK, the helper that runs tools automatically when Claude calls them. It needs to stop when a tool fails, but no method returns the tool results.

*Cause.* The Python runner has `generate_tool_call_response()` for this, and the Ruby runner has no such hook. The results are still reachable. When `runner.next_message` returns, the turn's tools have already run, and their results form the final, user-role message in `runner.params[:messages]`. They have not yet gone to Claude, because the next request sends them.

*Fix.* Step the runner yourself and read the last message on each pass.

```ruby
client = Anthropic::Client.new
runner = client.beta.messages.tool_runner(
  model: Anthropic::Model::CLAUDE_OPUS_5_6,
  max_tokens: 1024,
  tools: [MyTool.new],
  messages: [{role: "user", content: "Run my_tool with the query 'hello'."}]
)

loop do
  message = runner.next_message
  break unless message

  tool_results = runner.params[:messages].last

  if tool_results && tool_results[:role] == :user && tool_results[:content].is_a?(Array)
    tool_results[:content].each do |block|
      if block[:type] == :tool_result && block[:is_error]
        raise "Tool failed: #{block[:content]}"
      end
    end
  end

  puts message.content
  break if message.stop_reason != :tool_use
end
```

`MyTool` is your own tool class. The guard confirms that the last entry has the role `:user` and Array content before iterating. A block counts as a failure when its type is `:tool_result` and `:is_error` is set. Raising ends the loop, while logging the error and continuing leaves Claude to deal with it. The loop also exits on a nil message or a stop reason other than `:tool_use`.

*Related case.* The PHP runner is more closed: it does not currently expose results before appending them, and it forwards exceptions from a `run` closure as `is_error: true` results. There, the manual `pushMessages()` pattern is the way to inspect or replace error content.